A systems administrator at a manufacturing company wants to give everyone the corporate brand for Claude's slide decks, but his team doesn't use Git. Claude Desktop on third-party (3P) shares organization design systems (brand folders packaged as plugins) through a plugin marketplace, and that marketplace can be a file on a web server.

For design systems, he serves the file from the organization's inference gateway or bootstrap server. If he prefers a different web server, that works in Claude Desktop 6.6395.0 or later once two values are in place:

- `manifestSha256` in the marketplace's entry
- `sha256` for the plugin's archive in marketplace.json

Should the design system not appear, `main.log` in the app's logs folder helps: `unpinned` beside the plugin's name means setting `manifestSha256`, and `unverified` means adding the archive's `sha256`.